**Dynamic workflows: on until you decide otherwise**

Dynamic workflows, a beta feature, are enabled by default on a self-hosted Claude Managed Agents server. With them, agents' scripts run inside your server. Unlike features such as MCP servers or web tools, which are off after installation until you set them up, this one needs no action to be active, so decide whether you want to keep it on.